Connecting GitHub for Claude Code cloud sessions is done once. In the browser, sign in at claude.ai/code with your claude.ai account, continue to GitHub when prompted, and approve the authorization request. GitHub CLI users can connect from the terminal instead. Team and Enterprise plans have a prerequisite: connecting github.com in the browser works only after an Owner of the Claude organization turns on the GitHub connector at **Organization settings > Connectors**. Reload claude.ai/code after the connector is on.